A machining cell supervisor kept a lathe running past its planned hours to finish an order. Next morning, the report shows the lathe's availability above 100%, and he suspects a bug.

It need not be one. The `daily-production-report` skill in Anthropic's Claude for Manufacturing plugin reports OEE with its three components, availability, performance and quality, always shown separately. According to the skill, availability can exceed 100% when a machine ran unscheduled overtime, and its instruction to Claude for that case is "Report it; do not clamp it."

Clamping would mean capping the figure at 100%. The skill rules that out, so the supervisor sees the availability figure as computed, including the part above 100% that came from the unscheduled overtime run.